**`ANTHROPIC_*` variables forwarded by a Python sandbox launcher**

`ANTHROPIC_WORK_ID`, `ANTHROPIC_SESSION_ID`, and `ANTHROPIC_WORK_SECRET` are set from each work item that the Python SDK poller claims in self-hosted Claude Managed Agents (beta). The launcher forwards them, plus `ANTHROPIC_ENVIRONMENT_ID` and `ANTHROPIC_BASE_URL` (only when set on the host), using `-e` flags. Your own launcher can replace `docker run`. The second block runs inside an async function, where `work` is the claimed item.

```python
SANDBOX_ENV = (
    "ANTHROPIC_ENVIRONMENT_ID",
    "ANTHROPIC_WORK_ID",
    "ANTHROPIC_SESSION_ID",
    "ANTHROPIC_WORK_SECRET",
    "ANTHROPIC_BASE_URL",
)
```

```python
env = os.environ | {
    "ANTHROPIC_WORK_ID": work.id,
    "ANTHROPIC_SESSION_ID": work.data.id,
    "ANTHROPIC_WORK_SECRET": work.secret or "",
}
forward = [arg for name in SANDBOX_ENV for arg in ("-e", name)]
launcher = await asyncio.create_subprocess_exec(
    "docker", "run", "--rm", "--detach", *forward, "your-image", env=env
)
await launcher.wait()
```